**Where an admin registers the Box server for Claude Desktop**

Making Box available to Claude Desktop users on third-party inference takes a new server entry in the Enterprise Admin Console. Starting at claude.ai, the admin opens **Organization settings**, finds **Desktop 3P**, and goes to its **Connectors** page. There, **Add → Blank** creates an empty entry to complete for Box's remote MCP server, and **Save changes** stores it. The section that holds this button and the resulting entry is called **Managed MCP servers**.